A company's IT trainer wonders how criminals manage to use AI tools that have protections built in. Anthropic's July 2026 article on the cybersecurity company Outtake addresses this: even with strong safeguards and controls, bad actors can mask their use of AI behind seemingly benign purposes that hide malicious intent.

The article gives three examples the trainer can teach. Code generation platforms can create convincing login portals. Agentic go-to-market tooling can power the distribution of phishing attacks. Image generation capabilities can spoof identity.

Outtake's founder and CEO, Alex Dhillon, described the effect: “The average attack is not only executed faster because of AI, but it also captures deeper access due to AI”. He added that from a bad actor's point of view, “it's actually a great time to be running attacks.” The article says traditional cybersecurity defenses struggle to keep up.